**Read the Windows prompt, then pick the Claude Code install command**

The prompt tells a Windows user which shell is open, and the shell determines how to install Claude Code natively. A plain `C:\` with no prefix means CMD. There, download the installer, run it and delete it:

```batch
curl -fsSL https://claude.ai/install.cmd -o install.cmd && install.cmd && del install.cmd
```

When the letters `PS` come first, as in `PS C:\`, the window is PowerShell, and the matching line is this one:

```powershell
irm https://claude.ai/install.ps1 | iex
```